**Doesn't the OneSignal plugin's verify skill just check that my code compiles with the SDK in it?**

It goes well past the build. The verify skill in the OneSignal plugin for Claude Code checks the integration end to end. It builds and runs your app, then waits for the first real device subscription to register with OneSignal. Once a device has subscribed, it sends a real test push. The last check happens server-side: the skill confirms on OneSignal's side that the message was actually delivered. Verify is the last of the plugin's three skills, following setup and credentials, and one of the plugin's suggested prompts is "Send me a test notification and confirm it arrived".